An intern at a real estate firm must write a Python function that cuts property descriptions into fixed-length pieces, repeating a little text at each boundary, for an application built on the Claude API.

This is size-based chunking with overlap, used in RAG (Retrieval Augmented Generation) pipelines. A basic implementation:

```python
def chunk_by_char(text, chunk_size=150, chunk_overlap=20):
    chunks = []
    start_idx = 0
    while start_idx < len(text):
        end_idx = min(start_idx + chunk_size, len(text))
        chunk_text = text[start_idx:end_idx]
        chunks.append(chunk_text)
        start_idx = (
            end_idx - chunk_overlap if end_idx < len(text) else len(text)
        )
    return chunks
```

By default, each chunk holds up to 150 characters and the overlap is 20. After saving a chunk, the function steps back by `chunk_overlap` characters to start the next one. When a chunk reaches the end of the text, `start_idx` becomes `len(text)` and the loop stops. The intern can pass other values for `chunk_size` and `chunk_overlap`.